**Purging session data on an older Claude Code version**

An administrator deleting local session data should check the installed Claude Code version before choosing a command, because the name changed. Anywhere from v2.1.126 up to v2.1.287, the sequence that stops background sessions and then purges looks like this:

```bash
claude daemon stop --any
claude project purge --all --yes
```

Starting with v2.1.288, the second line is written `claude purge --all --yes`, using the `claude purge` command.